User profiles, the records whose IDs attribute requests to end customers, don't necessarily show up right away on Claude Models on Google Cloud (Google managed). A newly created one can need a minute or more to reach that platform. For that reason, create the profile at the point the end customer signs up. Creating it just ahead of the customer's first request leaves too little time for it to arrive.